`getZRLocationStructure` and `updateZoomRoomsLocationStructure` are the two Zoom Rooms API operations on the path `/rooms/locations/structure`. The first uses `GET` to read the Zoom Room location structure, and the second uses `PUT` to update it.

```
GET https://api.zoom.us/v2/rooms/locations/structure
PUT https://api.zoom.us/v2/rooms/locations/structure
```

The Zoom plugin's `rooms.md` file in anthropics/knowledge-work-plugins lists them among the 10 operations tagged Zoom Rooms Location.